`denyWrite` is a list under the `filesystem` key of the Python Agent SDK's sandbox settings. Listing a file there keeps sandboxed commands from writing to it. Give each file as an absolute path, such as `/home/user/project/.env`. The settings dict is passed through the `sandbox` option of `ClaudeAgentOptions`, with `enabled` turning on sandbox mode.

```python
from claude_agent_sdk import ClaudeAgentOptions

options = ClaudeAgentOptions(
    sandbox={
        "enabled": True,
        "filesystem": {"denyWrite": ["/home/user/project/.env"]},
    }
)
```